A product manager at a mobile game studio wants to know how many players finished the tutorial last week. The numbers sit in the studio's ClickHouse Cloud database, and she is nervous about accidentally changing anything while she looks. The ClickHouse plugin for Claude Code fits her case, because the SQL queries it lets users run against their ClickHouse Cloud data are read-only: they retrieve data without modifying it. According to the plugin's listing in the Claude marketplace, these queries give "instant analytical answers"; that speed is the listing's own claim. With the plugin connecting Claude to the studio's database, she can put her question about tutorial completions in ordinary words and get the answer from a read-only query.